A partner at a small buyout firm already spends much of her day working in Claude, and the files for her current acquisition sit in a Papermark data room. She wants to know whether she can handle those files from the same place instead of opening another application.

Papermark is listed as a plugin in the Claude marketplace at claude.com/marketplace/plugins/papermark. Its one-line summary reads "Manage your data rooms and tracked documents from Claude." A data room, in Papermark's description, is a secure workspace where deal teams keep their most important documents.

To set it up, she opens the Papermark listing and uses its "Add to Claude" link. The plugin connects Claude to her Papermark data room, so her data rooms and tracked documents can be managed from within Claude.